Which effort level applies once the message that chose it has been folded into a summary? Not the one that message set. The Claude API uses a level from a later message as soon as one is set; until then it uses the request's top-level `output_config.effort`, and with no top-level value it uses the model's default. A developer who raised effort mid-conversation and wants it to continue should set it again in a later message or at the top level. This is how on-demand compaction (beta `compact-2026-09-04`) treats per-message effort.